A site reliability engineer named Tomás notices that spans from his team's workspace are arriving in two different monitoring tools, and he wonders whether something is misconfigured.

It may be working as designed. Anthropic's Terraform provider describes a telemetry destination as an OpenTelemetry OTLP/HTTP endpoint with its headers, content settings and workspace coverage. A destination belongs to an organization, and a workspace's spans go to every enabled destination that covers that workspace. If two enabled destinations both cover Tomás's workspace, both receive its spans.

To check, he can read each destination with the `anthropic_telemetry_destination` data source and look at two read-only attributes: `workspaces`, which says which of the organization's workspaces the destination covers, and `state`, which says whether it receives deliveries.